**I'd like to grant access based on which employee asked Claude Tag, or on their groups. Which token claim has that? I saw `platform_user_id` mentioned somewhere.**

The Claude Tag identity token has no such claim. It names your organization and the agent making the request, but nothing in it names the person behind the request, and it carries no `groups`, `roles` or `scope` claims.

`platform_user_id` is one of three reserved names, along with `actor_sub` and `account_id`, that are absent from every token, so don't write a rule that depends on them. An absent claim is omitted entirely rather than sent empty. Authorize on `sub`, the subject that identifies one agent in one organization.